**Can the Anthropic Java SDK send Bedrock calls through our VPC interface endpoint? I was told the Bedrock URL is hardcoded.**

That was true until version 3.13.0. Earlier releases of the Anthropic Java SDK had `BedrockBackend`, the backend for Amazon Bedrock, send every request to `https://bedrock-runtime.<region>.amazonaws.com`. Version 3.13.0, released on 2026-11-23, added a custom base URL, so requests can go to another address such as a VPC interface endpoint.

You can set it in two ways. One is in code, on the builder:

```java
BedrockBackend.builder().baseUrl(...)
```

The other is the `ANTHROPIC_BEDROCK_BASE_URL` environment variable, which works together with `fromEnv()`. Changing the URL doesn't change the signing: requests are still signed for the region you configured, so keep that region set correctly.